**I canceled my batch in Java, but the status doesn't say "canceled". Did it fail?**

*I expected `processingStatus()` to print `canceled` or `ended` after canceling a Claude Message Batch. It printed something else.*

Nothing went wrong. In the Claude Java SDK, the `MessageBatch` that comes back from `client.messages().batches().cancel(...)` reports a `processingStatus()` of `canceling`.

```java
MessageBatch canceled = client.messages().batches().cancel(batch.id());
System.out.println(canceled.processingStatus()); // canceling
```

The word `canceled` belongs to a different place: it is one of the per-request outcomes in the batch results, read through `response.result().canceled()`. If you write checks against the batch-level status, remember that `processingStatus()` returns a class and not a Java enum, so compare values with `equals`.